**Decision guide: can my deployment run a Claude agent that thinks across tool calls?**

Anthropic's tutorial "Build an agent that thinks across tool calls" has an inventory agent look up records with one `get_record` tool, reason between calls, and retain that reasoning across turns. Four checks tell you whether it fits your setup.

**Is your platform covered?** The capability is stable on all of these:

- Claude API
- Amazon Bedrock, and Amazon Bedrock (bedrock-runtime)
- Claude Platform on AWS
- Claude Models on Google Cloud, both Anthropic managed and Google managed
- Microsoft Foundry

**Is your model listed?** The supported IDs, grouped by family, are:

| Family | Model IDs |
|---|---|
| Fable | `claude-fable-5-2`, `claude-fable-5-1`, `claude-fable-5` |
| Mythos | `claude-mythos-5-2`, `claude-mythos-5-1`, `claude-mythos-5`, `claude-mythos-preview` |
| Opus | `claude-opus-5-6`, `claude-opus-5-5`, `claude-opus-5`, `claude-opus-4-8`, `claude-opus-4-7`, `claude-opus-4-6`, `claude-opus-4-5-20251101` |
| Sonnet | `claude-sonnet-5-6`, `claude-sonnet-5-5`, `claude-sonnet-5`, `claude-sonnet-4-6` |
| Haiku | `claude-haiku-5-5`, `claude-haiku-4-5-20251001` |

The tutorial's Python code uses `claude-opus-5-6`. Two of the IDs carry a date suffix, `claude-opus-4-5-20251101` and `claude-haiku-4-5-20251001`, so copy them in full.

**What is its ZDR status?** The feature is ZDR eligible. Restrictions apply to Covered Models.

**Do you have the prerequisites?** Following along takes two things: the SDK for the language you work in, and a credential for the Claude API.